A small logistics company runs its shipment-tracking tools on a server inside its own network. A developer there wants a Claude agent to call those tools and has been planning to copy the data somewhere public every night as a stopgap.

MCP tunnels on Claude Platform are the feature to look at. In a tunnel setup, a connector called cloudflared makes an outbound connection to the tunnel edge, and a proxy that you run routes Anthropic's requests to your upstream MCP server.

Before scheduling the work, the developer should know that MCP tunnels on Claude Platform are in research preview. Trying them requires asking for access first, through the request form at https://claude.com/form/mcp-tunnels. The shipment-tracking integration can be tested over a tunnel once that access is in place.